The sheet music that a choir director received as a PDF has wide empty margins, and she wants to trim them so the notes fill more of her tablet screen. The pdf skill's reference in Anthropic's anthropics/skills repository shows how to crop a page with the Python library pypdf. The crop is made by setting the four edges of the page's `mediabox`, which are `left`, `bottom`, `right` and `top`, all measured in points. The page is then added to a `PdfWriter` with `add_page` and written to a new file.

```python
from pypdf import PdfWriter, PdfReader

reader = PdfReader("input.pdf")
writer = PdfWriter()

page = reader.pages[0]
page.mediabox.left = 50
page.mediabox.bottom = 50
page.mediabox.right = 550
page.mediabox.top = 750

writer.add_page(page)
with open("cropped.pdf", "wb") as output:
    writer.write(output)
```

This example crops only the first page, and the four numbers are example values that she adjusts to her margins.